**Q: In my Python batch handler I passed `invocation["arguments"]` straight to the target tool, assuming it was a dict. Why isn't it?**

The schema declares it as a string. In the `batch_tool` specification from the Claude Academy course "Claude with Amazon Bedrock", a tool that lets Claude invoke several other tools in one call, each invocation's `arguments` field has `"type": "string"` and the description "The arguments to the tool, encoded as a JSON string". Claude sends JSON text there, not an object.

Decode it before calling the target tool:

```python
tool_name = invocation["name"]
args = json.loads(invocation["arguments"])
tool_output = run_tool(tool_name, args)
```

Here `run_tool` is your existing function that runs a tool by name. The `name` field is a plain string and needs no parsing.